**Q: I'm new to this. If I pull live media out of a Zoom meeting on Windows, what format does it actually come in?**

Raw video arrives as YUV420, also called I420, and raw audio arrives as PCM. Those formats come from the raw video capture guide for the Zoom Windows Meeting SDK. That guide is part of the partner-built Zoom plugin in Anthropic's knowledge-work-plugins GitHub repository, a Claude plugin for planning, building and debugging Zoom integrations. It shows how to capture raw video data from Zoom meetings with the Windows Meeting SDK, so code that follows it should expect I420 video frames and PCM audio.